The initiating-coverage skill in Anthropic's anthropics/financial-services repository splits an equity research initiation report into five numbered tasks and tells Claude to execute a task immediately when the user names it. Its example pairs a request with the expected response:

```
User: "Use initiating-coverage, Task 1 for Tesla"
Response: ✅ Execute Task 1 immediately
```

This differs from a general request for a whole report, where Claude is told to ask which task to start with.